A curriculum writer is adapting a lesson in which students read an article and then write an opinion piece. She assumes the support should depend on the students' grade and is unsure which part of the lesson to support. The English language arts (ELA) reference of Anthropic's `k12-lesson-differentiation` skill selects the primary scaffold by literacy task, not by grade level. Claude is told to pick it from a task-to-scaffold table before applying the scaffold density cap, which limits embedded scaffolds to 1–2 per task. If a lesson spans multiple task types, the pick is the scaffold for the task where below-level students most need support. In her lesson, that means a main idea + evidence organizer if the reading is the greater need, or a claim–reason–evidence frame if the writing is.